**External key and GCP project error details objects**

`BetaExternalKeyNotFoundErrorDetails` and `BetaExternalKeyProviderMismatchErrorDetails` are the external key error details objects in the Claude API's Beta reference. Two more objects relate to GCP (Google Cloud) projects. Each of the four fixes its `error_code` to one string:

```
BetaExternalKeyNotFoundErrorDetails object
  error_code: "external_key_not_found"
BetaExternalKeyProviderMismatchErrorDetails object
  error_code: "external_key_provider_mismatch"
BetaGCPProjectControlledByAnotherOrganizationErrorDetails object
  error_code: "gcp_project_controlled_by_another_organization"
BetaGCPProjectNotVerifiedErrorDetails object
  error_code: "gcp_project_not_verified"
```